**Enforcing a guardrail across a whole organization**

An organization that needs a deterministic guardrail to hold for all of its Claude Code users needs a control that individuals can't undo through their own local configuration. Anthropic says there is exactly one way to get this. In "Steering Claude Code," published June 18, 2026, it pointed to managed settings, which admins deploy and which a user's local config is unable to override.